**Q: My `/ultrareview` run once died only after the cloud session had started, because of GitHub access. Does Claude Code catch that earlier now?**

It does, starting with Claude Code 2.1.248. When you run `/ultrareview <PR#>`, it checks before launch that the GitHub account connected to your Claude account can access the repository. If it can't, the command explains how to fix the problem instead of failing after the cloud session starts.

A related GitHub check arrived in the same release: `/web-setup` warns you when the GitHub CLI token lacks the `workflow` scope. The warning exists because pushes to very large repositories can be rejected without that scope.